Radware Agentic AI Protection integrates with the Claude Compliance API, the interface through which security platforms monitor Claude activity. It inspects Claude Enterprise chat interactions for sensitive-data exposure, for OWASP LLM and agentic AI violations, and for other agentic security threats. Security teams use the results to evaluate their posture across agents and tools and to decide which risks to address first.